**Worked example: a graduate student plans a thesis project**

Suppose a graduate student has a rough thesis idea and a committee meeting ahead. She turns to the scientific-problem-selection skill, part of the Bio-Research plugin in Anthropic's knowledge-work-plugins repository. Graduate students are its primary audience, and it names thesis choice, qualifying exams and committee meetings as the occasions for them to use it.

Her first decision is how much time to set aside. The skill's "Time Paradox" says that scientists typically give days to choosing a problem and years to solving it, and that this imbalance limits impact. She budgets the 2-4 weeks that the skill lists for a graduate student's comprehensive planning.

The recommended focus for her is Skills 1-3 (ideation, risk, impact) plus Skill 9 (complete workflow). She starts with Skill 1, Intuition Pumps, which generates high-quality research ideas over about 1 week and leaves her with a Problem Ideation Document. Skill 2, Risk Assessment, takes 3-5 days to identify and manage project risks, recorded in a Risk Assessment Matrix. Skill 3, Optimization Function, takes 2-3 days to define success metrics in an Impact Assessment Document.

To judge the idea, she uses the skill's two evaluation axes: likelihood of success on the X-axis and impact if successful on the Y-axis. The component skills help shift an idea rightward, toward greater feasibility, and upward, toward greater impact.

Skill 4, Parameter Strategy, is outside the listed graduate focus. If she later wants to decide what to fix and what to keep flexible, it takes 2-3 days and produces a Parameter Strategy Document.